Claude Tag, which puts Claude in Slack, starts with open member access in channels. Once a Slack workspace is connected, anyone in that workspace can invoke Claude in a channel, and having a Claude account is not a requirement. This default stays in place until an Owner of the Claude organization narrows it. The narrowing control depends on the plan: Team plans restrict by Claude account in the organization (outside Slack Connect channels), and Enterprise plans restrict by role.